**I use Claude Code through a third-party provider and never chose a permission mode. After updating, my sessions open in auto mode. Is that a bug?**

No, it is an intended change in Claude Code 2.1.283. Interactive sessions that run on a third-party provider, or that have telemetry switched off, now begin in auto mode when no permission mode has been configured. The change covers only that unconfigured case. If you want to start in a different mode, set `permissions.defaultMode`, which still overrides the auto mode default.